An engineer at a language-tutoring startup opens a control on the Security posture page in claude.ai. Everything looks normal, so he fills in the dialog box and clicks **Attest**. Only then does a message appear: "This control's attestation has a comment that this page no longer shows for your organization."

The timing identifies the case. This message appears only after clicking **Attest** in the dialog box, and nothing shows on the attestation before that click. The page refused the save because saving might delete a comment that his organization cannot see.

His first step is to contact the Anthropic account team. He should not try the save again, ask another member to try it, or clear the attestation first. A repeated save can in some cases delete the comment without showing it, and clearing deletes it with no way to undo the deletion.